Fallback on the Claude API sends a refused request, one that a safety classifier declined, to another model. It usually works because every model has its own safeguards, so a second model can often answer what the first one declined. Repeating the request on the original model is a poor substitute, since the same model usually declines it again. The trade-off is that the answer comes from the fallback model, which might be less capable.